**Reasons a team isn't ready to migrate yet**

A server on an older release, images that haven't been pushed, a Helm 4 version below 4.1.1, or an account lacking cluster administrator rights each rules out starting. Fix whichever applies: upgrade the self-hosted Claude Managed Agents server to the latest release, get that release's archive and push its images, use Helm 3 or Helm 4.1.1 or later, and obtain administrator rights on the GKE cluster. With those in place, and with automated sync switched off, the move to Agent Sandbox `v1beta1` can begin.